**`PermissionRequest` versus the `permission_prompt` notification**

`PermissionRequest` is the Claude Code hook event to use when you need a signal the moment Claude asks for permission to use a tool. A `Notification` hook with the `permission_prompt` type is slower, because Claude Code runs it only after the prompt has waited about six seconds. There is one exception: Claude Code doesn't run `PermissionRequest` hooks for a sandboxed command's network request. To get a signal for that prompt, use the `permission_prompt` notification type.